Thirty attendees at a meetup are about to build agents with the same Anthropic API key. One of them, a mobile developer, asks how she will tell her cloud resources from her neighbour's.

The app in Anthropic's "Ship Your First Managed Agent" workshop keeps everything apart by name, because a workshop room usually shares one key. The first run gives her a handle, a personal label such as `ada-4f2c`, and saves it in `.sre-state.json`. To choose her own, she sets `SRE_HANDLE` in `.env`.

Every agent, environment, skill and memory store the app creates has her handle in its name. Where the API accepts metadata, the resource is tagged with the handle too. The handle separates names only: the workshop's README warns that anyone holding a shared key can read or delete anything it can reach.